**`TypeError` and `url_refused` in Claude for Microsoft 365 skill load records**

`TypeError` appears as the `reason` in `Bootstrap skill failed to load`, the OpenTelemetry warning record that the Claude for Microsoft 365 add-in sends when an admin-provisioned skill from a bootstrap endpoint doesn't load. It usually means that the browser handed the add-in no response, or only part of one. The typical causes are a network that blocks the host, missing CORS headers, or a server that redirects. Another value, `url_refused`, points to the skill entry itself: its `url` is not a valid HTTPS URL.